**Questions and answers: interface and notice changes in Claude Code 2.1.274**

All answers describe the release of September 17, 2026.

**Where can I see saved memories in VS Code?**
The extension's Customize menu gained a Memory entry. It shows the saved memories, the memory folders and the auto-memory toggles. A second new entry, Instructions, is for editing the CLAUDE.md files.

**Can a cloud session be diffed against something other than its base branch?**
Yes. Claude Code on the web added a "Compare against" picker to the session's diff view, and it accepts any branch.

**My GitHub connection dropped. Was my routine switched off?**
Not at the first failed check, which was the earlier behavior. In Claude Code on the web, a routine whose owner has no GitHub connection began skipping the run and retrying for up to 72 hours.

**Will a routine restart by itself after my subscription was paused?**
The on-hold notice stopped promising that. It was changed to tell you to turn the routine back on yourself.

**Someone published a new version of an artifact. Why did my local session stay quiet?**
A version published elsewhere stopped starting a turn in local sessions. Claude picks up the news from a later Artifact tool result. A publish based on the older version is halted before sending, with the newer page supplied for merging.

**When can a Claude Tag owner decide how guests are treated?**
Up front. The Add channel and Add workspace forms in Claude Tag admin settings received a Guests setting with four choices: Inherit, Allow, Channel only and Restrict.